# Review of a rollout plan: a second tenant on self-hosted Claude Managed Agents

The plan under review adds a second deployment of self-hosted Claude Managed Agents for a new tenant. Each planned step is quoted, followed by the review comment.

> Run the Docker Compose stack on the existing host, which has a Docker Engine release older than 28.3.3.

Upgrade to 28.3.3 or later first. The stack publishes port 8400, the default API port, on the host's `127.0.0.1`, and under some earlier releases machines on the local network can reach a port published on loopback. If the port should be published on a different address, set `CMA_PUBLISH_ADDRESS` in `.env`.

> Later, move the server from Compose to a service manager, keeping the egress gateway.

The gateway is the optional proxy between sandboxes and the internet. The server's listener for it uses plain HTTP and answers with stored credential values. The Compose stack and the server Helm chart let only the gateway reach that listener. After the move, we must enforce that ourselves.

> Copy the single sign-on settings, including `audiences`, from the first deployment.

Give the new deployment `audiences` entries that no other deployment lists, so that it refuses the first deployment's tokens. If we later split by trust level, each level's deployment should give roles only to callers allowed at that level and set no `default_role`.

> Reuse the model gateway and secret manager settings unchanged.

To tell the deployments apart at the model gateway, give each its own value for a header such as `x-tenant-id` under `inference.headers`. Keep the two deployments' secrets apart in the secret manager too.